**Knowledge-base retrieval versus an interactive wizard**

*I'm fairly new to agents and building two: one digs through our knowledge base, and the other is a setup wizard that waits for the user's choice after every tool call. Should either have Claude call tools from code?*

Use it for the first. The feature is programmatic tool calling on the Claude API: Claude writes code that calls your tools in a code execution container, with tool version `code_execution_20260120` or later. Agentic search and retrieval is a strong fit, since most of that work is repeated querying and filtering of results, which a script handles.

The wizard is a weak fit. Tools that need immediate feedback from the user between calls suit programmatic calling poorly, so regular direct tool calls are the better match for that agent.